# How to keep V2 code running on TypeScript Agent SDK 0.2.x

These steps are for maintaining existing TypeScript code written against the V2 session API, an experimental interface that was removed in Agent SDK 0.3.142 and is no longer supported. The supported route forward is `query()`.

**1. Pin the package.** The 0.2.x line is the last one that contains V2, and the next version after it is 0.3.142. Fix the major and minor version at install time:

```bash
npm install @anthropic-ai/claude-agent-sdk@0.2
```

**2. Check whether Claude Code needs its own install.** In most cases it does not, because a native Claude Code binary for your platform comes with the SDK as an optional dependency. Certain installs do require a separate one, and the install note in the Agent SDK quickstart lists them.

**3. Identify single-turn calls.** A simple query with no session to maintain uses `unstable_v2_prompt()`. The answer is in `result.result`, read after confirming the `subtype`:

```typescript
import { unstable_v2_prompt } from "@anthropic-ai/claude-agent-sdk";

const result = await unstable_v2_prompt("What is 2 + 2?", {
  model: "claude-opus-4-7"
});
if (result.subtype === "success") {
  console.log(result.result);
}
```

**4. Identify session calls.** Anything beyond one prompt goes through a session, which has three operations. `createSession()` or `resumeSession()` (imported as `unstable_v2_createSession` and `unstable_v2_resumeSession`) begins or continues the conversation, `session.send()` submits a message, and `session.stream()` returns the response.

**5. Confirm that each session is closed.** On TypeScript 5.2 or later, an `await using` declaration closes the session when its block exits. Calling `session.close()` does the same job by hand.